Your team owns the bucket but can't read the sealed data that arrives in it. That's the arrangement when a workspace uses a Google Cloud Storage bucket in your own cloud account with Enterprise Frontier Safeguards, a beta offering from Anthropic. Plan on the bucket as the place where this data is kept, and don't expect to open it. The data is called Sealed Safety Data, and the feature that puts it in your account is customer-owned storage.